**The `ending_date` parameter**

`ending_date` closes a date range on List User Activity, the beta Claude API endpoint `GET /v1/organizations/analytics/users` (Claude Enterprise plan, `read:analytics` scope). It is an exclusive bound and is valid only together with `starting_date`. The value can be at most today and at most 366 days after `starting_date`. When omitted, it defaults to today; that default is resolved once, when the first page is served, and reused for the rest of the pagination sequence.

```http
GET /v1/organizations/analytics/users?starting_date=2026-03-01&ending_date=2026-04-01
```